An online furniture retailer has capped what it will spend per resolved support ticket. While hunting for shorter waits, a developer finds two options that look promising in tests: letting the model work harder, and moving to a bigger model. She wonders whether either can be listed as a free win.

Neither can. On the Claude API, effort sets how many tokens the model spends on thinking, text and tool calls, and in an agent loop it usually changes the number of calls too. A larger, more capable Claude model sometimes finishes in fewer turns. Both belong in a latency test, and both are levers that cost money.

What a higher effort level adds per task counts against the workload's cost limit, and so does what a larger model adds. She should compute the extra cost per ticket for each option, and check it against the retailer's cap before recommending it.